### Empty Go module, want to call Managed Agents

*Just ran `go mod init`. What do I fetch, and what goes at the top of the file for Claude Managed Agents?*

Add the Anthropic Go SDK with one command, noting the `/v2` at the end of the path:

```bash
go get github.com/anthropics/anthropic-sdk-go/v2
```

A Managed Agents program then imports up to three packages:

```go
import (
    "context"

    "github.com/anthropics/anthropic-sdk-go/v2"
    "github.com/anthropics/anthropic-sdk-go/v2/option"
)
```

The `context` package supplies the `ctx` that calls such as `client.Beta.Agents.New` take first, for example `context.Background()`. The main SDK package gives you `anthropic.NewClient()` and the parameter types. You need `option` only when you set client options like `option.WithAPIKey(...)`, so a program that builds its client with no options can leave that line out.